# Compose-Style and Edit-Style Prompts for Nano Banana 2 Compared

The QuickDesign skill (plugin `quickdesign`, repository anthropics/claude-plugins-community) distinguishes two ways to prompt Nano Banana 2 when `@Image1`, the first reference image, shows an avatar.

| | Compose style | Edit style |
|---|---|---|
| Opening | "Compose a vertical 9:16 UGC selfie frame using two reference images..." | `Edit @Image1: add ...` or `Take @Image1 as-is and only change ...` |
| Skill's guidance | Yields a fresh AI-looking image inspired by `@Image1` | Default for UGC (user-generated content) |

With compose style, the skill warns, Nano Banana 2 only approximates the avatar's identity, and the original photo's lighting, grain and lo-fi authenticity disappear. Its UGC advice also rules out re-listing scene details that the reference already shows, and it calls for stripping quality-upgrade phrases such as "photo-realistic", "studio quality" and "8K", because they trigger regeneration.

A related rule concerns length. Verbose re-description of unchanged details fights the reference, so a prompt should name just the change in action, state or setting. The skill's example is "Same person, same outfit, same setting — now without the crystal in mouth", and it notes that the Seedance video model follows the same principle.

The skill's compact prompt template opens with "Compose". It keeps the identifying details of `@Image1` identical, requires the product to match `@Image2` (and `@Image3` if supplied) exactly in textures, colors, stitching and brand text with no invented details, and sets scene, pose and lighting. It ends with an "ANATOMY GUARD" demanding exactly five fingers per hand, no extra digits, two normal feet, and hands and wrists clearly connected to forearms.

Framing also affects likeness. The skill rates tight selfie crops as the strength of Nano Banana 2 and says faces can drift in full-body wide shots, so half-body or selfie framing is preferred when identity is critical.